**The agent clearly declined something mid-session, yet no event in our logs marks a refusal. How is that possible?**

Refusals have only one reporting channel in a Claude Managed Agents session (beta) with async tools: the idle event. While a script is still working, the thread stays `running`, so nothing reports the refusal during that time. If the agent reads a message before the thread goes idle, no event ever reports it. Suppose a long script is busy when the refusal happens, and you send a follow-up right away. On the primary thread that message leaves scripts open, the agent can read it before they end, and the refusal then goes unreported.